**Live scan view in the Claude Security plugin**

The live scan view is a display that the Claude Security plugin for Claude Code opens when you start a vulnerability scan in a terminal session. The plugin's mod draws it in a pane or in a band above the prompt, and it needs Claude Code v2.1.292 or later. Pressing `Ctrl+X X` once shrinks the pane to a band, and pressing it again hides the band. While the scan is still running, `/claude-security-view` brings the view back. To disable it, enter `/plugin configure claude-security` and change the **Live scan view** setting.